**The Export button in the Claude Desktop on 3P configuration window**

**Export** is a button in the in-app configuration window of Claude Desktop on 3P, which opens from **Developer > Configure Third-Party Inference…**. Clicking it produces a configuration file: a `.mobileconfig` file for macOS or a `.reg` file for Windows. The administrator then deploys that file with MDM (mobile device management). In a setup for Google Cloud's Agent Platform, formerly Vertex AI, exporting comes after choosing the provider, entering credentials and adding a model.